# Briefing: the warnings built into `/matter-intake`

**Subject:** the flags and cautions in the `/matter-intake` skill of the litigation-legal plugin (repository anthropics/claude-for-legal), which brings a new matter into an in-house litigation portfolio.

**Missing outside counsel.** The outside counsel step gathers the firm, the lead partner, that partner's email address, the engagement letter status (`signed | pending | none`), and the budget authorization amount with its approver. The email is collected because the plugin's `/oc-status` command uses it to draft status requests. Where a matter is rated medium risk or higher and has no outside counsel assigned, Claude is told to flag it.

**Missing legal hold.** When no hold has been issued and the matter is active litigation, or litigation is reasonably anticipated, the skill directs Claude to flag the gap urgently. Claude also offers to run this command once intake is complete, with the matter's slug (its short identifier) filled in:

```
/litigation-legal:legal-hold [slug] --issue
```

**Thin risk calibration.** Risk triage is scored against the house calibration in the plugin's CLAUDE.md config file. If that calibration is thin, the instruction is not to fake precision: Claude uses the user's gut and records the thinness.

**A provisional theory.** In the `matter.md` file that the skill writes, the initial theory paragraph carries this tag:

```
[SME VERIFY — theory at intake is a working hypothesis; confirm with outside counsel before any filing or material communication that assumes this framing]
```

The tag marks the theory recorded at intake as a hypothesis, and it names outside counsel as the party who confirms it before a filing or material communication relies on it.